# Comparing Grafana MCP Server Tools by Their Leading Verb

The Claude marketplace on claude.com lists a plugin called the Grafana MCP Server, which users can add to Claude from its listing page. It is an MCP server, meaning it provides Claude with named tools, and it opens access to Grafana dashboards, datasources, alerting and more. This comparison takes nine of those tools and sorts them by the verb that starts each name.

**`create_`** starts three of the nine: `create_folder`, `create_snapshot` and `create_datasource`. The first two belong with the dashboard, folder and snapshot tools, and the third is a datasource tool.

**`delete_`** starts one, `delete_snapshot`, the counterpart in name to `create_snapshot`.

**`get_`** starts three. Two are dashboard tools: `get_dashboard_by_uid` and `get_dashboard_panel_queries`. The third, `get_assertions`, is on the tool list but belongs to neither the dashboard group nor the datasource group.

**`check_`** starts `check_datasources_health`, the datasource tool that sits beside `create_datasource`.

**`generate_`** starts `generate_deeplink`, which, like `get_assertions`, stands apart from those two groups.

Read by subject instead of by verb, the same nine names divide into five for dashboards, folders and snapshots, two for datasources, and two others. Both tools with "dashboard" in their names begin with `get_`, while the folder, snapshot and datasource subjects each have a `create_` tool.